**My understanding is that World Wide Technology's Claude quoting automation checks the parts list and prices itself. Correct?**

Correct. The Claude automations built by sales operations at World Wide Technology (WWT) include validation of the bill of materials, which is the list of hardware and software in the configuration. According to Anthropic's case study, it confirms that the list matches what the customer asked for and carries the correct pricing from WWT's vendors. Greg Schloemann, VP in WWT's AI Transformation Office, said: "With our initial launch, we're automating routine quotes, which frees our advisors to focus on the complex, high-value work that needs a human touch, and to spend more time supporting our sellers and customers."